**PreCompact hook output**

The stdout of a Claude Code PreCompact hook, which runs just before a conversation is compacted, becomes instructions for the compaction summary. This applies only when the hook exits with code 0 and doesn't block the compaction. Each hook's stdout should be kept under 10,000 characters. Output beyond that cap is not passed along whole: Claude Code cuts it at the limit and appends a marker.